# Questions and Answers: What `@anthropic-ai/sdk` Supports

The Anthropic SDK for TypeScript (npm package `@anthropic-ai/sdk`, GitHub repository anthropics/anthropic-sdk-typescript) lets server-side TypeScript or JavaScript code call the Claude API. These answers cover the limits Anthropic states for it.

**Which TypeScript versions work?**
TypeScript >= 5.0 is supported.

**Which runtimes are supported?**
The list includes Node.js 20 LTS or later (versions that have not reached end of life), Deno v1.28.0 or higher, Bun 1.0 or later, Cloudflare Workers, Vercel Edge Runtime, and Nitro v2.6 or greater.

**Can it run under Jest?**
Jest 28 or greater is supported with the `"node"` environment. The `"jsdom"` environment is not supported at this time.

**Does it work in a web browser?**
Browser use is disabled by default, to avoid exposing secret API credentials.

**Is every module in the repository part of the public API?**
No. The `src/internal` directory is explicitly excluded. Anthropic's README for that directory says its modules fall outside the package's public API and that they will change between releases. The wording is "will change", so a project should expect differences in those modules as new versions of the SDK come out.

**What does that mean for an application that uses the SDK?**
Code that depends on a module from `src/internal` depends on something that is not public and is not held stable across releases. The SDK's own getting-started example imports its client from the package name instead:

```js
import Anthropic from '@anthropic-ai/sdk';
```